A message thread should never serve as an application's conversation database. This beta feature of the Claude Messages API gives no confirmation of storage: responses to create requests and continue requests alike are silent on whether the turn was kept. A missing turn comes to light only when the following continue request is sent. Your application therefore remains the source of truth. Save each message yourself, and write the replay path (resending the full conversation in a new create request) at the start of the project.